**Choosing which remote MCP servers Claude Code connects to**

An administrator who keeps an MCP allowlist in the JSON on the Enterprise Admin Console's **Claude Code** page has two options for remote servers. Allowing all of them, apart from blocked ones, takes a single wildcard entry:

```json
{ "serverUrl": "*" }
```

Allowing only a few means dropping the wildcard and giving each permitted server its own entry with its URL. In that second arrangement, unlisted remote servers from developers, projects, and plugins don't connect. Both options use the `serverUrl` entry inside the `allowedMcpServers` list.